The Apollo plugin for Claude Code and Cowork is driven by plain-language requests, and its marketplace listing gives one example prompt per skill. Contact enrichment is shown with "Who is the CEO of Figma?" Prospecting is shown with "Find me 20 CFOs at Series B fintech companies in the US with over 200 employees." For sequence loading, the example is "Find and enroll decision-makers at my top 10 target accounts into my Q1 outbound sequence."